**The Grafana (self-hosted) plugin for Claude Code**

Grafana (self-hosted) is a plugin listed in the Claude marketplace at claude.com/marketplace/plugins/grafana-mcp. It is intended for self-hosted Grafana, or for any Grafana that can be reached with a service-account token. Its job is to connect Claude Code to a live Grafana instance, and it does so through the official Grafana MCP server. An MCP (Model Context Protocol) server supplies tools that Claude Code can call, and this one adds 40+ tools for AI-assisted observability workflows.

The server is not hosted remotely. The plugin runs the official `grafana/mcp-grafana` Docker image, and the marketplace listing marks its Grafana component as "Runs on your computer". Two things are therefore involved in any session: the Grafana MCP server, running locally in Docker, and the live Grafana instance that it talks to.

The listing's short description names six areas that become reachable this way: dashboards, Prometheus, Loki, alerting, incidents and OnCall. Prometheus is where the plugin queries metrics, and Loki is where it queries logs. The fuller description divides the tools into nine major categories:

1. Dashboards
2. Datasources
3. Prometheus
4. Loki
5. Alerting
6. Incidents
7. OnCall
8. Navigation
9. Annotations

Comparing the two lists shows that Datasources, Navigation and Annotations are the three categories that the short description leaves unnamed. All nine come from the same local server, so a single installation of Grafana (self-hosted) brings the whole set of 40+ tools into Claude Code.